A developer tries to hook Claude Code up to his team's issue tracker by himself, and Claude cannot use it. Only web search and the tools his administrators supplied are available.

The cause is **Member-added connectors**, a Claude for Government setting on the **Connectors** card, under **Integrations** on the admin portal's **Config** page. Connectors let Claude reach other systems, and this setting decides which ones members can use in Claude Code beyond web search and those administrators add. The choices are **None** (the default), **Only these** with an **Allowed connectors** list, and **Any connector**. His administrator can select **Only these** and list the tracker's connector. The setting applies to Claude Code and Claude Desktop 2.2553.0 or later. It takes effect only once the agency has the **Claude Code** section on the Config page, which during early access appears once the agency has access.